# Two kinds of hooks in the Claude Agent SDK

A hook is logic that intercepts an agent at a key execution point, such as the moment before a tool call runs. The Claude Agent SDK, in both Python and TypeScript, offers two ways to define hooks, and the two run side by side.

**Filesystem hooks** live in `settings.json`. The SDK loads them when the setting sources option (`settingSources` in TypeScript, `setting_sources` in Python) includes the relevant source. They are the same hooks that interactive Claude Code sessions use, which makes them the best choice for sharing hooks between CLI sessions and SDK sessions. Five types are supported:

| Type | What it does |
| :- | :- |
| `"command"` | Runs a shell script |
| `"http"` | Sends a POST to an endpoint |
| `"mcp_tool"` | Calls a tool on a connected MCP server |
| `"prompt"` | Has an LLM evaluate a prompt |
| `"agent"` | Spawns a verifier agent |

**Programmatic hooks** are callback functions passed directly to `query()`. They run in the application's own process and can return structured decisions, such as denying a tool call with a stated reason. They fit application-specific logic, structured decisions, and in-process integration.

Delegation does not escape either kind. A subagent is an agent that handles an isolated subtask in a fresh context. Filesystem hooks fire in the main agent and in any subagents it spawns, and programmatic hooks fire inside subagents as well. The choice between the two therefore depends on where the logic belongs, since both reach subagents. A check that developers also need in their Claude Code CLI sessions goes in `settings.json`, while a check tied to one application's code goes in a callback.